The financial-analysis plugin, the core vertical plugin of Anthropic's Claude for Financial Services, carries four modeling skills, each with its own slash command:

- comps-analysis (`/comps`): comparable company analysis with trading multiples.
- dcf-model (`/dcf`): DCF (discounted cash flow) valuation with WACC (weighted average cost of capital) and sensitivity analysis.
- lbo-model (`/lbo`): a leveraged buyout model.
- 3-statement-model (`/3-statement-model`): populates 3-statement financial model templates.

Anthropic's repository states that models drafted by its agents are meant for review by a qualified professional and are not investment advice.